The Expensify MCP server, listed in the Claude marketplace, opens a user's Expensify account to questions asked directly from Claude. This works once the server is connected. The subjects named in the listing are expenses, reports, reimbursements, receipts, trips, chats, tasks, invoices, and spending trends. That range covers individual records, such as a receipt or an invoice, as well as patterns in spending.